# How to schedule a weekly campaign metrics digest with Claude Tag

Claude Tag is Claude working inside Slack: you mention `@Claude` in a channel, it posts progress in that thread, and the result lands there too. If your marketing team pulls the same campaign numbers at the start of every week, a single message can set up a recurring report so that nobody has to ask each time.

**1. Confirm that the channel has a data warehouse connection.** The digest runs queries, so the channel needs a warehouse such as BigQuery or Snowflake. To see what is connected, ask:

```text
@Claude what can you access from this channel?
```

An admin can add the connection if it is missing.

**2. Post the scheduling message in the channel where the numbers get discussed.**

```text
@Claude every Monday at 9am Eastern, post last week's campaign metrics as a chart: signups by campaign, week-over-week change, and a two-line note on anything unusual.
```

The message gives the cadence (every Monday), the period covered (last week), the format (a chart), and the contents: signups by campaign, the change from the week before, and a two-line note on anything out of the ordinary.

**3. Keep the timezone in the message.** Claude Tag schedules run in UTC, which is why the example says "9am Eastern" and not just "9am." If your team works in another timezone, replace "Eastern" with that one. Don't drop the word.

**4. Revisit the schedule when plans change.** Scheduled work isn't permanent. You can list what has been scheduled with Claude Tag, and you can cancel the digest later, for instance once the campaigns it tracks have ended.